**Where's the switch to make our Claude Console org findable at signup?**

It's on the Security page, and the feature is called organization discovery. To enable it:

1. Log in to the Claude Console as an Admin.
2. Go to the Security page, where your organization's domains are listed at the top.
3. Find the domain you want people to search for and click the toggle under Discoverable.
4. Under User provisioning, find New member approval and choose "Approve automatically" or "Require admin approval."

The last choice sets how join requests are handled. Discovery applies only to organization accounts, and if your organization has single sign-on (SSO) enabled, SSO must be turned off first.